After an afternoon of setup, Tomás wants proof that his team's inventory API token actually reaches the API. His team runs Claude Code's self-hosted Agent Proxy and stored the token as a secret reference, meaning claude.ai holds only an id while the proxy holds the value.

The check runs from a real session. He picks a read-only path that answers 401 when no token is sent, puts it in place of `<path>`, starts a new session on one of the team's runners, and sends this prompt:

```text
Run curl -sS -o /dev/null -w '%{http_code}\n' https://api.example.com/<path> and tell me what it prints.
```

A 200 shows that the token works. If the session reports 401, he checks three things: the stored value, whether it begins with the `Bearer ` prefix, and whether the host is in the connector's **Allowed websites** field on claude.ai.